**Design note: one cleanup tool for the Claude API and Claude Platform on AWS**

The tool calls the beta Delete External Storage endpoint on either platform. The path, the method and two headers are shared, while the host and the authentication differ.

On the Claude API, the request carries an API key as a bearer token:

```bash
curl https://api.anthropic.com/v1/organizations/external_storage/$EXTERNAL_STORAGE_ID \
    -X DELETE \
    -H 'anthropic-version: 2026-10-21' \
    -H 'anthropic-beta: efs-2026-10-01' \
    -H "Authorization: Bearer $ANTHROPIC_API_KEY"
```

Through Claude Platform on AWS, it goes to a regional AWS host, is signed with SigV4 and names a workspace:

```bash
curl https://aws-external-anthropic.$AWS_REGION.api.aws/v1/organizations/external_storage/$EXTERNAL_STORAGE_ID \
    -X DELETE \
    -H 'anthropic-version: 2026-10-21' \
    -H 'anthropic-beta: efs-2026-10-01' \
    --aws-sigv4 "aws:amz:$AWS_REGION:aws-external-anthropic" \
    --user "$AWS_ACCESS_KEY_ID:$AWS_SECRET_ACCESS_KEY" \
    -H "x-amz-security-token: $AWS_SESSION_TOKEN" \
    -H "anthropic-workspace-id: $ANTHROPIC_AWS_WORKSPACE_ID"
```

**ID validation.** The tool must not insist on the `estrg_` prefix. Through Claude Platform on AWS, storage whose `provider_config.type` is `aws` is identified by its bucket ARN, written `arn:<partition>:s3:::<bucket_name>`, where `<partition>` is the partition of the bucket's region.

**Logging successes.** The log records `external_storage_id` from the response. The `id` field always holds the same value but is deprecated, so the tool ignores it.

**Logging failures.** The tool recognizes four endpoint-specific codes. Three come with HTTP 400: `external_storage_in_use`, `external_storage_in_workspace_policy` and `invalid_storage_arn`. The fourth, `sandbox_egress_restricted`, comes with HTTP 403. After `external_storage_in_use` on `draining` storage, the tool warns the operator that an irreversible removal may have started and that `status.removal_started` on the storage shows whether it did.